**Is there a way to test that Anthropic can reach my Azure key before I commit a workspace to it?**

Yes, Claude Platform has a check for this. Once you've added a customer-managed encryption key (CMEK) from Azure Key Vault, find it in the **Encryption keys** list on the Data retention page of the Claude Console and click **Verify** beside it. A passing check displays **Connected**, and a failing one displays **Connection failed**.

One known cause of failure is a key without the organization tag `anthropic-org-<ORGANIZATION_UUID>=true`. Verifying comes before attaching the key to a workspace, and the order matters: attaching can't be undone, and the key can't later be removed from the workspace or replaced.